**What's the right way to write `agent` in `anthropic_beta_deployment` so the deployment keeps up with agent edits?**

Include `version` and point it at the agent resource's own attribute:

```hcl
agent = {
  agent = {
    id      = anthropic_beta_agent.reporter.id
    version = anthropic_beta_agent.reporter.version
  }
}
```

In the Anthropic Terraform provider, every change to an agent publishes a new version. Written as above, an apply that changes the reporter agent also moves the deployment onto that new version. The `version` key is optional, but leaving it out doesn't mean "always latest". A deployment given only an `id` stays on the version it has when the agent gets a new one. Note the nested shape as well: the outer `agent` is the deployment's argument, and the inner `agent` object holds `id` and `version`.